**How to pull a token profile from the Usage and Cost Analytics API**

This procedure shows how a Claude API organization's tokens divide by model and by kind. It needs a credential for the Usage and Cost Analytics API. The right credential varies with organization type and platform, and individual accounts do not have one. The call costs no tokens, since it fetches a report and runs no inference.

**1. Request daily rows per model.** Send this request with these query parameters:

```
GET /v1/organizations/analytics/usage
  group_by[]=model
  time_bucket_width=1d
  starting_at=<a UTC midnight>
  ending_at=<a later UTC midnight>
  limit=1000
```

Both ends of the range sit on UTC midnights.

**2. Collapse the range if a total is enough.** Leave out `time_bucket_width` and the response holds a single row per model covering the whole period.

**3. Read the token fields.** Every row separates tokens into five quantities:

| Kind | Field |
|---|---|
| Uncached input | `uncached_input_tokens` |
| Cache reads | `cache_read_input_tokens` |
| Cache creation | `cache_creation.ephemeral_5m_input_tokens` and `cache_creation.ephemeral_1h_input_tokens` |
| Output | `output_tokens` |

These are the same quantities that cost levers such as prompt caching and output trimming act on, so the row maps directly onto possible changes.

**4. Slice further where needed.** The model is one grouping among several. The endpoint also groups by `api_key_id`, `workspace_id`, `service_tier` and `context_window`, among other dimensions. A Claude Enterprise organization is the exception for three of these, because it cannot split its reports by API key, workspace or service tier.